**Allow members to add previous Claude Science app work**

**Allow members to add previous Claude Science app work** is the admin setting that controls whether members can bring work from the standalone Claude Science app into the organization in Claude. With it off, nothing can be added, and each member's work remains where it was stored. Turning it on later lets members add that work then. The exception is organizations with HIPAA compliance enabled, which can't add work after March 31, 2027. Admins who leave it off should ask members to keep their own copies of what they need.